**The Claude Console wizard gave me a handful of IDs for our Idira SWA workload. Where do they all go if I don't want them hardcoded in Python?**

Put them in environment variables on the workload. Each one tells the Anthropic SDK part of your Workload Identity Federation setup for Idira Secure Workload Access (SWA):

- `ANTHROPIC_FEDERATION_RULE_ID` holds the federation rule's ID.
- `ANTHROPIC_ORGANIZATION_ID` holds the organization's ID.
- `ANTHROPIC_SERVICE_ACCOUNT_ID` holds the Anthropic service account's ID.
- `ANTHROPIC_WORKSPACE_ID` holds the workspace's ID.

Add `ANTHROPIC_IDENTITY_TOKEN_FILE`, set to `/run/swa-agent/anthropic/token`, the file where spiffe-helper keeps the workload's JWT-SVID identity token. With all five set, the Python client takes no arguments:

```python
import anthropic

client = anthropic.Anthropic()

message = client.messages.create(
    model="claude-opus-5-6",
    max_tokens=1024,
    messages=[{"role": "user", "content": "Hello, Claude"}],
)
```